While auditing laptops, an administrator notices that a shared server can use a developer's SSH agent from a Claude Desktop session's terminal. The developer's host entry says `ForwardAgent yes`, but the administrator believed the app ignored that.

The connection carrying the session does ignore it. The session's terminal, however, runs its own `ssh` when it can't use that connection, and whenever the built-in SSH client makes the connection. Versions before Claude Desktop 4.16336.0 let that `ssh` apply the entry's forwarding, Kerberos delegation and `LocalCommand` settings, so `ForwardAgent yes` forwards the user's agent to the host. In 4.16336.0 or later, the terminal's `ssh` leaves the forwarding settings, `GSSAPIDelegateCredentials`, `RemoteCommand` and `LocalCommand` off too. Updating the developer's app to 4.16336.0 or later ends the forwarding.